A scheduled task in Claude Cowork can run account research ahead of each prospecting block, so the briefs are ready in advance. Create one by asking Claude or by opening Scheduled in the sidebar. For example:

```
Set up a scheduled task for every Monday at 7am: run /account-research on the next five accounts in my target list and write each brief to the matching folder under Accounts.
```

Here `/account-research` is the Sales plugin skill that researches a company and builds a one-page brief.